**"Citations aren't covered for HIPAA." True?**

*Someone on a forum claimed that Claude's document citations sit outside HIPAA readiness altogether. Is that accurate?*

That claim is wrong. Claude's citations feature, which returns the exact document passages behind each statement in a response, has a HIPAA status of Eligible. An application that needs HIPAA readiness can therefore use citations. The endpoint this applies to is `/v1/messages`, the Messages API, which is also where you enable the feature by setting `"citations": {"enabled": True}` on a `document` content block. The forum poster may have been thinking of the caveat on zero data retention: citations are eligible there as well, but with restrictions that apply to Covered Models. That caveat is attached to zero data retention, and the HIPAA status reads simply Eligible.